To make a Claude Tag Bundle usable in a Slack channel or a Slack workspace, take the Bundle's identifier (it begins with `capp_`), put it in place of `{bundle_id}` in `/v1/organizations/claude_tag/bundles/{bundle_id}/targets`, and send a POST request to that path. That call is the Attach Bundle endpoint, which belongs to the organization-level Claude Tag part of the Claude API and is in beta.